**Is there a way to get Fitch credit data into Claude, and what would it cover?**

Yes. The Claude marketplace lists a plugin called Fitch Solutions, with the tagline "Fitch credit intelligence, inside your AI workflow." Its listing names three bodies of content: Fitch Ratings credit research and data, CreditSights intelligence, and BMI country and sector risk analysis. According to the listing, all three are reached "through a single, governed MCP connection," so the one plugin is presented as the route to Fitch Ratings, CreditSights and BMI material together. The marketplace page has an "Add to Claude" link for the plugin.